**How repeated syncs avoid duplicate agents**

Applying the same Managed Agents file twice should update one resource instead of producing two. For that, the second run of `ant apply` (Anthropic CLI) needs to know which IDs were created earlier. The record is written on the first run, and its location is whichever directory the command was launched from, which makes the repo root the right place to start. It belongs in version control alongside the resource files, and its name is `claude-lock.json`.